The RocketReach connector for Claude supports prospecting on signals. Its marketplace listing names four types: companies hiring for specific roles, company news such as funding, people who recently changed jobs or were promoted, and buyer intent. One condition applies to the last of these, since the depth of intent data depends on the user's plan.